**`"error"` on every request**

`"error"` is the `prefix_mismatch_behavior` value that turns each failed prefix check, where content before a resent thinking block changed, into a 400 error to catch in code. Sending it on every request gives one consistent result, as does an append-only integration, whose code causes no failures. Without either, code has to catch the 400 and also watch for failing thinking that reached Claude with no error. In Python, with the beta header and `history` holding the conversation's messages:

```python
response = client.beta.messages.create(
    model="claude-opus-5-6",
    max_tokens=16000,
    thinking={
        "type": "adaptive",
        "block_binding": {"prefix_mismatch_behavior": "error"},
    },
    messages=history,
    betas=["thinking-binding-controls-2026-08-01"],
)
```